**Q: I'm new to Qonto and keep seeing "operator" and "analyst" mentioned. What are those?**

They are the two AI agents that Qonto's AI Lab built into the Qonto app, and both run on Claude. According to Anthropic's case study on Qonto, the lab had two goals for users, and each goal became an agent. The operator agent serves the first goal, saving users time on admin and finance tasks, by taking on high-frequency work such as payroll transfers and invoicing. The analyst agent serves the second, turning a customer's Qonto data into insight, by answering questions about past and present transactions.